# Decision guide: can you delete this customer-owned storage record?

Customer-owned storage, part of the Enterprise Frontier Safeguards beta, relies on a record that tells Anthropic about your bucket. The Claude Console calls it a storage destination, and the Admin API calls it an External Storage. This guide covers buckets on Google Cloud Storage.

**Has any workspace ever used the bucket?**
If none has, the API status is `pending_configuration` or `available`, and deletion is allowed. If one has, the status stays `active` or `draining`, even once the last workspace is detached. A delete request then fails with `error.details.error_code` set to `external_storage_in_use`, and the next step is to contact your Anthropic account team.

**Does your organization's policy list the bucket?**
A listed bucket makes the delete fail with `external_storage_in_workspace_policy`. You can fix this yourself: take the bucket out of the policy in the Claude Console and send the delete again.

**Are you working in the Console or in code?**
In the Console, find the destination under **Storage destinations**. When it shows **Needs setup** or **Ready**, open its row menu and select **Delete**. In a script, the Python SDK call takes the record's ID, and Anthropic deletes the record at once:

```python
import anthropic

client = anthropic.Anthropic()

deleted = client.beta.organization.external_storage.delete(
    "estrg_01SDCCSbTxrXDpWc1phhtcfK"
)

print(f"id: {deleted.id}")
```

**Do you expect the bucket to disappear too?**
It won't. With either method, only Anthropic's record goes away. The bucket and Anthropic's grants are left in your Google Cloud project.